# Briefing: Starting a Zoom Webhook Integration

This briefing summarizes what the `setup-zoom-webhooks` skill, part of the partner-built Zoom plugin for Claude in anthropics/knowledge-work-plugins, says about requirements, events and official sample code. A Zoom webhook is an event that Zoom delivers over HTTP.

## Requirements

A team needs three things before it can receive these events:

- a Zoom app on which Event Subscriptions are enabled
- an HTTPS endpoint that accepts the webhooks
- a webhook secret token, used to verify requests

Questions about OAuth setup go to a different skill, `zoom-oauth`.

## Events to choose from

The skill lists five event types as common. Three follow the course of a meeting, one concerns recordings and one concerns users.

| Event | Meaning |
|---|---|
| `meeting.started` | A meeting has started |
| `meeting.participant_joined` | A participant joined a meeting |
| `meeting.ended` | A meeting has ended |
| `recording.completed` | A cloud recording is ready |
| `user.created` | A new user was added |

An application that acts on finished cloud recordings therefore looks for `recording.completed`, which is a separate event from `meeting.ended`. One that reacts to added users looks for `user.created`.

## Official samples

Four GitHub repositories are named as official samples by Zoom. Node.js developers have `zoom/webhook-sample`, and Go developers using Fiber have `zoom/Go-Webhooks`. The PostgreSQL sample is `zoom/webhook-to-postgres`, and the header auth sample is `zoom/zoom-webhook-verification-headers`.